`anthropic.advisor` threads in Claude Managed Agents (beta) are spawned by the platform, one for each consultation of the advisor model by the session's primary thread, and each terminates itself when done. A multiagent session is limited to 25 child threads, but these advisor threads are exempt and do not count toward that number. They still appear in the session's thread list.